Grace leads the events staff at a museum and has never written a line of code. Her colleagues already ask AI to draft invitations and tidy up schedules, each person on their own. She would like to take the next step and have agents work with the group, but she assumes any training on the subject is meant for engineers.

She is in the intended audience for "Building Effective Human Agent Teams (Beta)" on Claude Academy. The course is for team leads and innovators whose organizations already use AI in single-player mode, meaning that people ask it to help complete tasks, and who want to make the jump to multiplayer AI, meaning a human-agent team. No technical background is needed. Since the museum staff already use AI individually, Grace meets the starting point the course assumes.